**Q: We're designing a table to store the output of List Effective Spend Limits. What columns does each row give us?**

Each row in the `data` array returned by the Claude API's `GET /v1/organizations/spend_limits/effective` (Claude Enterprise organizations only) has nine fields:

- `actor`: a user or a scoped Admin API key
- `amount`: the effective limit, or `null` if none applies for that period
- `auto_raise`: details of an automatic raise, or `null`
- `currency`: the ISO 4217 billing currency code
- `period`: `"daily"`, `"weekly"` or `"monthly"`
- `period_to_date_spend`: spend so far in the current period
- `scope`: a scope object
- `source`: the scope that the limit was inherited from
- `spend_limit_id`: the ID of the limit

Rows are per member and period, so a user ID alone is not a unique key.